**`x-api-key` and `Authorization: Bearer` in Claude Managed Agents requests**

`x-api-key` is one of two headers that can carry the API key on a call to a Claude Managed Agents (beta) endpoint. The other is `Authorization`, with the value `Bearer <key>`. Whichever holds the key, the request also needs an `anthropic-version` header, such as `2026-10-21`. SDK releases that send that version value use the Bearer form. Managed Agents endpoints require an `anthropic-beta` header as well.

```
anthropic-version: 2026-10-21
x-api-key: <key>
```